A session budget in Claude Managed Agents (beta, header `managed-agents-2026-04-01`) affects whether the session accepts messages. Once a session with async tools has reached its budget, the API rejects a `user.message` event with status 400. Raise the budget or remove it to fix the error. When you set a higher amount, write it in cents: "500" is $5.